`invalid_request_error`, sent by the Claude API with HTTP 400, points to a problem in the format or parameters of the request. Four common triggers are:

- The request body contains malformed JSON.
- A required parameter is missing; the required ones are `model`, `max_tokens` and `messages`.
- A parameter has an invalid type, such as a string where an integer is expected.
- The `messages` array is empty.

This error is not retryable, so the request has to be corrected first.